**Q: I tried to find an activity for our organization being renamed or content redaction being changed. What should I be looking for in the compliance feed?**

Look for `claude_organization_settings_updated`. In the Compliance API's `GET /v1/compliance/activities`, that activity type (the `ClaudeOrganizationSettingsUpdated` object) records that organization settings were updated. The details are in its `updates` array, whose entries are typed by the setting that changed.

There are 190 possible kinds of entry. Examples include `name` for the organization name, `capabilities` for the organization capabilities setting, and `redact_content` for the organization's content-redaction setting.

```
GET /v1/compliance/activities?activity_types[]=claude_organization_settings_updated
```

After fetching these activities, loop over `updates` and check each entry's `type` to find the setting you care about.